Rania Vargas leads a backend team that has started letting Claude write a growing share of its code. Her worry is that this code might skip the quality and security checks her team has used for years. Browsing the Claude plugin marketplace, she finds SonarQube, a plugin made by SonarSource. Its stated purpose is to "Automatically enforce SonarQube code quality and security in the agent coding loop," meaning the cycle in which Claude reads, edits and writes files on her behalf. That matches her goal, because the checks are meant to apply while the agent works, not only afterwards. To try it, she installs the plugin, makes sure her team has a SonarQube instance (Server, Cloud or Community Build), and runs `/sonarqube:integrate` to set it up.